**I told Claude in chat that we're optimizing for cost, so I assumed that was settled. Why write the goal to a file too?**

A hill-climb can be resumed in a later session, and without a recorded goal that session may silently go back to climbing the score. The `/claude-api hillclimb` workflow, which iterates on a Claude-powered app against a fixed eval, therefore records the goal in `_state.json`. A cost goal looks like this, shown alongside `approve_each_round`:

```json
{
  "approve_each_round": false,
  "goal": {"target": "cost_usd", "direction": "lower", "hold": ["accuracy"]}
}
```

Here the target metric is `cost_usd`, the desired direction is lower, and accuracy is the metric being held steady while cost comes down.